**My hourly poller reads connectors and plugins. Is it going to flood our Activity Feed?**

It won't. Reads through the Connectors API record no activity at all. Among Plugins API reads, the Activity Feed can record just one kind: a download of a plugin's files from a member's personal marketplace, logged as `claude_plugin_archive_accessed`. Listing or retrieving plugins, versions and marketplaces adds nothing. The feed therefore can't show you who has been making those other reads.

Both APIs are part of the Admin API, and a Compliance Access Key with `read:compliance_org_data` can read them while the Compliance API is on. The Connectors API is a Claude Enterprise beta that requires `anthropic-beta: ce-connectors-2026-09-16` and is unavailable with HIPAA readiness enabled.